SEP-1302 (created 2025-08-05) suggested ending or folding in several Community Working Groups of the Model Context Protocol (MCP) as it unified them with the Steering groups. It listed agent-comms, load-balancing, tool-interfaces and schema-validation for retirement. The community server-identity and security groups were not retired; each was to merge with its Steering equivalent.